Clear metrics reveal whether an AI agent solution actually works, and they help create the momentum needed for wider adoption. They matter at the start of an initiative, which is best aimed at problems that everyone already agrees need fixing. This guidance for financial institutions comes from "Building AI agents for financial services," an October 30, 2025 article by Anthropic, which says that such metrics "make all the difference here."